**Q: I've inherited our platform's Enterprise Frontier Safeguards setup, and my first ticket says to move to a fresh encryption key. We're on Claude Models on Google Cloud (Google managed). What's involved, and do I disable the current key at the end?**

There are two actions: create another key, then save it the same way you would save a new bucket for Enterprise Frontier Safeguards (EFS, in beta).

Leave the current key enabled when you finish. It has to keep working until it expires, since Anthropic still needs it for the data already stored. All end customers in your project share the key for each region, and when a key is unavailable, their requests to any Claude model can be refused within about an hour, until it works again.